A developer named Tomasz built a research assistant as an MCP (Model Context Protocol) server. Its requests to the client's model run long, and users stare at an empty panel until the whole answer lands. He assumed the proposal that brought tool calling to sampling also let text arrive piece by piece.

It did not. SEP-1577, Sampling With Tools, created 2025-09-30, placed streaming for MCP sampling outside its scope. Sampling is the mechanism where a server asks the client for a model completion via `sampling/createMessage`. The SEP acknowledged that streaming could be important for longer-running cases and where latency counts, which is Tomasz's situation, but judged it would fit better together with streaming support in MCP tools. Tomasz should not rely on SEP-1577 for incremental output, and the current MCP specification is the place to confirm anything later.